The night before a board meeting, a planning manager changes several assumptions in a workbook that has both monthly and yearly tabs. She needs a quick test that nothing has come apart.

Three of the check formulas in the 3-statement-model skill's formula reference, in Anthropic's anthropics/financial-services repository, cover this:

```
BS Balance Check:       = Assets - Liabilities - Equity  (must = 0)
Cash Tie-Out:           = BS Cash - CF Ending Cash       (must = 0)
Cash Monthly vs Annual: = Closing Cash (Monthly) - Closing Cash (Annual)  (must = 0)
```

The BS Balance Check confirms that the balance sheet (BS) balances. The Cash Tie-Out compares Cash on the balance sheet with Ending Cash on the cash flow statement (CF). Cash Monthly vs Annual compares the closing cash of the monthly view with that of the annual view. Each is written as a difference that must equal 0, so any other result shows two figures that disagree.